"For admins: set up your organization" is the part of Claude Academy's Claude for nonprofits collection aimed at administrators. It lists four tutorials and one use case:

- "Claude for Nonprofits: Data handling and your AI use policy" (tutorial, 25 min)
- "Claude Enterprise Administrator Guide" (tutorial, 20 min)
- "Generate an AI policy" (use case, 15 min)
- "Claude Cowork Enterprise Admin Guide" (tutorial, 20 min)
- "Scaling workflows with Claude at your organization" (tutorial, 15 min)